**The AWS code prompt in "Building with the Claude API"**

Claude Academy's "Building with the Claude API" course evaluates an example prompt designed to help users with AWS use cases. The prompt covers three kinds of output:

- Python code
- JSON configuration files
- Regular expressions

Its key requirement concerns formatting. When a user asks for help with a task, the response should be clean output in one of those three formats, without extra explanations, headers or footers around it.